**Expectedness and SUSARs in the clinical-trial-protocol skill**

In the clinical-trial-protocol skill of Anthropic's healthcare plugin, an adverse event is expected if it is listed in the Investigator's Brochure, the device labeling or instructions for use (IFU), Protocol Section 3.3, or FDA-approved labeling. It is unexpected if it is not listed, or if it shows greater severity, greater frequency or a different body system than listed. A SUSAR, or Suspected Unexpected Serious Adverse Reaction, is an event that is unexpected, related and serious, and it requires expedited FDA/IRB reporting.